**I assumed there was no Rust SDK for MCP and I'd have to hand-roll the protocol over pipes. True?**

No. The Rust SDK for the Model Context Protocol (MCP) is published as the `rmcp` crate, and its code lives in the modelcontextprotocol/rust-sdk repository on GitHub. Along with the SDK itself, `rmcp` supplies a child-process stdio transport, which is what an MCP client uses to talk to a server running as a child process over standard input and output. In the Rust client tutorial for docs version 2026-07-28, that transport is brought in with one import:

```rust
use rmcp::transport::TokioChildProcess;
```

The tutorial depends on `rmcp` version 3.4 and turns on only the crate's client half, because the program being built is a client.